**`document` block, fully populated**

`document` is the content block through which the Claude Messages API reads two kinds of Files API upload: PDFs (`application/pdf`) and plain text (`text/plain`). The `source` object points to the stored file. The remaining three fields below are optional, and `citations` is the one that enables citations.

```json
{
  "type": "document",
  "source": {
    "type": "file",
    "file_id": "file_011CNha8iCJcU1wXNR6q4V8w"
  },
  "title": "Document Title",
  "context": "Context about the document",
  "citations": { "enabled": true }
}
```